**Q: Won't an automated comparison break when every store words its specs differently? One says "Memory," another says "RAM," and a third hides everything in a dropdown.**

Claude in Chrome is built to handle that mismatch. When it compares products across your open tabs, it normalizes the labels, meaning it maps different wordings onto one shared row or column, so "Memory" on one site and "RAM" on another end up side by side. It treats claims the same way: a battery listed as "up to 15 hours" and one listed as "12 hrs mixed use" get turned into comparable estimates. Specs buried in collapsible sections, such as a "Tech Specs" accordion, can be pulled out too.